Model selection is one way to reduce latency when working with Claude. Anthropic offers Claude models that differ in capabilities and performance characteristics, so picking the appropriate one lets an application optimize for its specific needs. The choice balances speed, intelligence and cost. This guidance comes from the evaluation set of the Claude Cookbook's retrieval augmented generation guide, published July 2, 2024.